Agent Battle is a competitive workshop on Claude Managed Agents. Each participant configures an agent made of four parts: a model, a system prompt, skills and MCP tools. Anthropic's cloud runs that agent, which drives a Minecraft bot on the participant's own machine over MCP. The winner is whoever collects the most diamonds. Ties go to the agent that used the fewest tokens, and only a participant's best single run counts.